A veterinary clinic's receptionist, Dana, sticks a paper note on her monitor each morning with the day's date and a reminder to go through the inbox. The clinic owner's nephew, who writes TypeScript, offers to have the email assistant show that message instead.

He can start from the `daily_summary` example in the email-agent demo (anthropics/claude-agent-sdk-demos). It is a listener, meaning a TypeScript file that exports a `config` and an async `handler`, and it uses the cron-based `scheduled_time` event. The handler reads the trigger time from `data.timestamp`, formats it with `toDateString()`, and shows it to the user through `context.notify`:

```typescript
export async function handler(data: { timestamp: Date }, context: ListenerContext): Promise<void> {
  await context.notify(`Good morning! Daily summary for ${data.timestamp.toDateString()}`);
}
```

The first parameter is typed `{ timestamp: Date }` rather than `Email`. The hour at which it runs is set separately, in the scheduler configuration.